For an AI agent that needs to write in a particular style, the Claude marketplace lists a set of 16 skills packaged as portable SKILL.md files. The listing calls them "production writing-style skills for AI agents." The plugin that contains them is named Writing Skills, and its page is claude.com/marketplace/plugins/writing-skills.